`Add-AppxProvisionedPackage` is the PowerShell command that provisions the Claude Desktop `.msix` package machine-wide on a Windows device being prepared for Claude for Government. It has to run from an elevated PowerShell session, and the equivalent DISM command can be used in its place. The alternative to running either command is a management system, for example Intune or Configuration Manager, that provisions the package for all users from the system account.